**Q: I have an old and a new version of an API file. What would plugin-dev's compare command in Claude Code tell me beyond changed lines?**

The `/compare-files` example in the plugin-dev plugin's command-development skill (anthropics/claude-plugins-official) asks Claude for a structured comparison report in four parts. It has `argument-hint: [file1] [file2]` and is run like this:

```
> /compare-files src/old-api.ts src/new-api.ts
```

Differences come first: lines added, removed and modified. Functional changes are next, covering breaking changes, new features, bug fixes and refactoring. The impact part identifies affected components, updates required elsewhere and migration requirements. Recommendations finish the report with code review focus areas, testing requirements and documentation updates needed.